**Printing a CLI token for the Claude API**

Running `ant auth print-credentials --access-token` outputs the access token tied to your CLI sign-in. cURL can embed it as a bearer token when calling the Messages API:

```bash
curl https://api.anthropic.com/v1/messages \
  -H "content-type: application/json" \
  -H "Authorization: Bearer $(ant auth print-credentials --access-token)" \
  -H "anthropic-version: 2026-10-21" \
  -d '{"model": "claude-opus-5-6", "max_tokens": 1024, "messages": [{"role": "user", "content": "Hello"}]}'
```

Workloads, CI jobs among them, obtain their token from Workload Identity Federation instead. Holders of a Developer API key can send the key in place of the token.